**Test setup** leaves three comparisons to you when you build customer-owned storage for Enterprise Frontier Safeguards (EFS, in beta) on Amazon S3 with your own tooling. This Claude Console check examines just two bucket policy statements, the ones that refuse other setups' roles. For the KMS key, it confirms only that Anthropic can use the key through Amazon S3. Compare these items with the CloudFormation template from the **Connect storage** dialog yourself:

- The remainder of the bucket policy
- The S3 Inventory configurations
- The KMS key's policy and its settings, such as rotation